# Following the IDs Through a Claude Managed Agents Run

Most Python code for the Claude Managed Agents beta passes an identifier returned by one call into another. Tracing those identifiers shows how the pieces fit.

**The file ID.** An input file is first uploaded: open it in binary mode and hand it to `client.beta.files.upload(file=f)`. The returned `id` is used in the second step, session creation, as the `"file_id"` of a `resources` entry, beside `"type": "file"` and a `"mount_path"`.

**The agent ID.** An agent is the persistent configuration a session runs, created once and referenced afterwards. `sessions.create` takes `agent=agent.id`, or a dict that names the version as well.

**The environment ID.** This goes in `environment_id`.

**The vault IDs.** Vaults contain credentials for the MCP server URLs declared on the agent. Because `vault_ids` is a list, a session may attach more than one.

```python
with open("data.csv", "rb") as f:
    file = client.beta.files.upload(file=f)

session = client.beta.sessions.create(
    agent={"type": "agent", "id": agent.id, "version": agent.version},
    environment_id=environment.id,
    async_tools={"type": "enabled"},
    resources=[{"type": "file", "file_id": file.id, "mount_path": "/data.csv"}],
    vault_ids=[vault.id],
)
```

**The session ID.** The new session has its own identifier, shaped like `"sesn_011CZxAbc123Def456"`. Three methods on `client.beta.sessions` accept it as `session_id`: `retrieve`, `archive` and `delete`. The fourth management method, `list()`, works without any argument.

```python
client.beta.sessions.retrieve(session_id=session.id)
client.beta.sessions.archive(session_id=session.id)
sessions = client.beta.sessions.list()
```